**Amazon Bedrock features in the Anthropic TypeScript SDK**

`skipAuth` is a setting on the Bedrock client that bypasses local auth requirements, and the Anthropic TypeScript SDK added it in version 0.51.0 (2025-05-15). Three more Amazon Bedrock changes came afterward:

- Version 0.57.0 (2025-07-21) brought better edge runtime support.
- Version 0.82.0 (2026-04-01) added support for API keys in the Bedrock SDK.
- Version 0.85.0 (2026-04-07) created the Bedrock Mantle client.